**Delete Service Account Workspace Member (Claude API)**

Delete Service Account Workspace Member is the Claude API endpoint that removes a service account from a workspace. It uses the DELETE method on a path that identifies the workspace and the service account:

```
DELETE /v1/organizations/workspaces/{workspace_id}/service_accounts/{service_account_id}
```

The endpoint requires an OAuth access token with the `org:admin` scope and does not accept Admin API keys.